**Blocked on the third request of the day**

Marcus, a freelance web developer, had barely begun work when Claude Code refused a request. He opened the pricing page, assuming he needed a bigger plan. The error read:

```text
API Error: Server is temporarily limiting requests (not your usage limit)
```

An upgrade isn't the fix here. This message means the API applied a short-lived throttle that has nothing to do with his plan quota. Claude Code can tell the two cases apart because a real plan-limit response carries unified quota headers, and this response arrived without them.

The recovery is to wait briefly and try again. If the error persists, Marcus should check status.claude.com. A used-up subscription allowance looks different, with messages such as `You've hit your session limit · resets 3:45pm`.